During code review for a recipe-scaling app, a reviewer sees the same key variable used twice in the Python process that runs the agent's tools locally, and suggests deleting one use as a duplicate.

Both uses should stay. The Claude Managed Agents SDK worker for self-hosted environments, `EnvironmentWorker`, polls the work queue and executes tools, and the environment key (`ANTHROPIC_ENVIRONMENT_KEY`) goes in two places: on the client and on the worker.

```python
environment_key = os.environ["ANTHROPIC_ENVIRONMENT_KEY"]
async with AsyncAnthropic(auth_token=environment_key) as client:
    ...  # also give EnvironmentWorker environment_key=environment_key
```

Python names the client argument `auth_token=` and the worker argument `environment_key=`. TypeScript uses `authToken` and `environmentKey`.

`EnvironmentWorker` exists only in the Python, TypeScript and Go SDKs. Console-generated keys don't work on Claude Platform on AWS, and the pre-built workers don't support Claude Models on Google Cloud (Anthropic managed).